A customer support product copied Anthropic's sample host allowlist into its web-browsing agent and plans to launch next week. The lead asks whether that function is enough.

It isn't production grade. With the browser toolset in the Anthropic Python and TypeScript SDKs (beta), you write the URL policy that vets `navigate` URLs, and readying it for production falls to you. Areas that need more work include:

- Clicked links, submitted forms, redirects and requests a page makes by itself. Only the driver operating the browser sees these, so intercept them there.
- Hostnames and URLs taken from page content, which an attacker can pick.
- Parsing URLs as the browser does, not locating the hostname with a plain string split.
- Schemes, which the SDK doesn't check. Refuse all that the driver shouldn't open.
- Container egress rules, for what no URL check can see.